Gmail, as offered in the Claude marketplace, is a connector that lets Claude search through a user's messages and read entire email threads. Reading a thread in full is how Claude gives the user context. According to the marketplace listing, connecting Gmail to Claude helps the user find important emails quickly, understand long conversations and stay on top of the inbox.